A finding about Anthropic's Terraform provider is narrowed to a single value: when a workspace changes several values at once, it is divided repeatedly until just one is left in the finding. Those workspaces come from four stages that each provider build goes through. Plans with no state belong to `fresh`, plans over unchanged and edited existing state belong to `live`, configurations plus a reference to every path belong to `validate`, and the last stage is `destroy`. The stages and the narrowing are part of `tfcompat` in anthropics/terraform-provider-anthropic.